The bot that a conference organizer commissioned enters the call under its own name, but its sponsor reel never appears. The contractor suspects the settings used to enter the meeting.

The video bot example in the Zoom plugin's Windows Meeting SDK guide (partner-built/zoom-plugin in anthropics/knowledge-work-plugins) shows those settings. It sets `userType` to `SDK_UT_WITHOUT_LOGIN` and fills a `JoinParam4WithoutLogin`, reached through `joinParam.param.withoutloginuserJoin`, with the meeting number, password and display name. It sets `isVideoOff = false` because video must be on to use the virtual camera, the custom source that replaces the camera feed. It sets `isAudioOff = true`.

```cpp
JoinParam joinParam;
joinParam.userType = SDK_UT_WITHOUT_LOGIN;

JoinParam4WithoutLogin& params = joinParam.param.withoutloginuserJoin;
params.meetingNumber = 1234567890;
params.psw = L"password";
params.userName = L"Video Bot";
params.isVideoOff = false;  // Video ON to use virtual camera
params.isAudioOff = true;
```

The guide lists `isVideoOff = true` as the cause when no video shows.